**Making a mod's slash command available before the first prompt**

For a command such as `/hello-tabs` to exist by the time someone starts typing in Claude Code, the mod (a plugin with hook code) registers it in JavaScript with this call:

```javascript
await $.command.register({ name: 'hello-tabs', description: 'Open the hello-tabs pane' })
```

The call can go in a hook that fires ahead of the first prompt and once more after each reload. That hook is `session.start`. It is also a place to load saved state, and it ends with `return next(e)`.